**So I get that notes are saved somewhere, but I'm curious about the order of things. When a fresh conversation begins, how does Claude find out what it wrote before? Does it jump into my request first?**

In the second session of the Claude Cookbook tutorial "Memory & context management with Claude Sonnet 4.6" (May 22, 2025), Claude looks at its notes before doing the requested work. The memory tool keeps those notes as files under `/memories`. Claude's first call is `view /memories`, which lists the directory and shows `review.md`. Its second call is `view /memories/review.md`, which reads the notes that it saved during the earlier web scraper review. Only after those two reads does it review the new code, an async API client in Python.